# Troubleshooting: cited text from the Claude API is not found in the PDF

**Situation.** A Python script takes `page_location` citations (the citation type that the Claude API returns for PDFs) and looks for each citation's `cited_text` with PyMuPDF's `page.search_for`. Some searches come back empty. The checks below follow the Claude Cookbook's Citations notebook, which uses `claude-sonnet-5-5`.

**Check 1: is the script searching the right page?** Citation page numbers count from 1, whereas `doc[page_num]` in PyMuPDF counts from 0. The end of the range needs extra care. In the notebook's example, text that appears only on page 1 is cited with `start_page_number` 1 and `end_page_number` 2, so the end number is one past the last cited page. Subtract 1 from the start and 2 from the end:

```python
start_page = citation.start_page_number - 1
end_page = citation.end_page_number - 2
for page_num in range(start_page, end_page + 1):
    page = doc[page_num]
```

**Check 2: has the search string been cleaned?** In the notebook's output, `cited_text` contains trailing spaces and `\r\n` line breaks. One citation ends in "from $514B to $575B. " with a space after the period. The notebook removes `\u0002` characters and trims surrounding whitespace before it searches:

```python
text_to_find = citation.cited_text.replace("\u0002", "")
text_instances = page.search_for(text_to_find.strip())
```

**Check 3: does the script handle a miss?** `page.search_for` may find nothing on a given page, so a match should not be assumed. Test the result and report each outcome, adding 1 to the index to print the human page number:

```python
if text_instances:
    print(f"Found cited text on page {page_num + 1}")
else:
    print(f"{text_to_find} not found on page {page_num + 1}")
```

With all three in place, the notebook's run on Amazon's 2023 shareholder letter printed "Found cited text on page 1" twice.